However few people run it, a maturing startup generally requires hiring, payroll, accounting and legal operations. It also has to grow further operational functions, among them financial reporting, compliance monitoring, contract management and customer support, a set that is broader and in some ways more consequential than the workflows automated at Launch. Anthropic makes this point about the Scale stage in "The Founder's Playbook: Building an AI-Native Startup," under the challenge of scaling organizational functions.